**Q: Can I give a Managed Agents deployment a path on my laptop so the agent gets my CSV?**

A `file` resource doesn't take a local path. Upload the CSV through the Files API first, then reference its ID as `file_id` in the `resources` array of the Claude API's beta `POST /v1/deployments` request. The file is mounted into each session that the deployment creates. By default it sits at `/mnt/session/uploads/<file_id>`, so the path ends in the ID. The optional `mount_path` field picks a different location inside the container:

```json
{
  "type": "file",
  "file_id": "YOUR_FILE_ID",
  "mount_path": "/workspace/data/sales.csv"
}
```

Here `mount_path` describes where the file appears for the agent, not where it comes from.